**How to join audio and mute yourself with the Zoom Windows Meeting SDK**

The Zoom plugin in the anthropics/knowledge-work-plugins repository includes a singleton hierarchy guide for the Windows Meeting SDK. The SDK arranges its objects as a tree of singletons: you do not construct a feature object, you navigate to it from a root service. Audio shows the routine clearly.

1. At app startup, before joining, create the Level 1 services with `CreateMeetingService()` and `CreateAuthService()`.
2. After joining the meeting, fetch the Level 2 controller for the feature you want. Levels 3 and 4, for specialized sub-features (`boController->GetBOCreatorHelper()`) and batch operations (`boCreator->GetBatchCreateBOHelper()`), are not needed for basic audio.
3. Apply the three steps that, according to the guide, every feature shares: navigate to the controller, register an event listener (the observer pattern), and call methods.

```cpp
IMeetingAudioController* audioCtrl = meetingService->GetMeetingAudioController();
audioCtrl->SetEvent(new MyAudioEventListener());
audioCtrl->MuteAudio(userId, true);
```

To connect to VoIP and mute your own user, pass 0 as the user ID, since 0 means self:

```cpp
audioCtrl->JoinVoip();
audioCtrl->MuteAudio(0, true);  // 0 = self
```

`IMeetingAudioController` covers mute and unmute, VoIP and audio device selection. It is one of three cross-platform media controllers. For video on/off, spotlight, pin and virtual background, fetch `IMeetingVideoController` with `GetMeetingVideoController()`. For screen or app sharing and share settings, fetch `IMeetingShareController` with `GetMeetingShareController()`. Both are used in the same three steps as audio.